Full-size uploads appearing in the middle of a conversation, when only the opening call should be heavy, point to a specific failure on the Claude API. They mean a follow-up call could not carry on from the earlier ones and the entire history went out again, which takes longer than never skipping it. Exceptions and error logs may show nothing, because an SDK helper can resend or abandon the arrangement on its own. The feature failing here is the message thread, and a tally of oversized requests past the first call, taken from byte counts, exposes it.